`client.messages.create(...)` in the Anthropic Python SDK accepts `user_profile_id` next to `model`, `max_tokens` and `messages`. Set it to an end customer's `uprof_` user profile ID, and the SDK sends that value in the `anthropic-user-profile-id` header, which attributes the Messages request to the customer. Other tools spell the option differently: `--user-profile-id` in the `ant` CLI, `UserProfileID` in Go and C#, `userProfileID` in PHP and `.userProfileId()` in Java.

```python
client = anthropic.Anthropic()

message = client.messages.create(
    model="claude-opus-5-6",
    max_tokens=1024,
    messages=[{"role": "user", "content": "Hello, Claude"}],
    user_profile_id=profile_id,
)

print(message)
```